A failed, discontinued or withdrawn drug program can never be ranked as a top-priority competitor, even with the same target or a late stage. It lands at Level 4, rising to Level 2 only when its failure bears directly on the drug under study. Other competitors take the highest level their stage, target or mechanism class reaches, with "ahead of the subject asset" counting only for programs sharing the target or mechanism class. These rules define the 1-to-4 threat levels, 1 being top research priority, in Anthropic's asset-comps skill from the anthropics/life-sciences repository.